**`claude mcp add-from-claude-desktop` on Windows and Linux**

`claude mcp add-from-claude-desktop` is the Claude Code command for adding MCP (Model Context Protocol) servers from Claude Desktop. Version 2.1.359, released January 5, 2027, extended it to two more operating systems, Windows and Linux.

```
claude mcp add-from-claude-desktop
```

Running `claude --version` shows whether the installed Claude Code is at 2.1.359 or later.